**Q: Users of my Claude support bot often wander off for ten minutes and then come back. What happens to the cached system prompt?**

With the default 5-minute cache, a system message that goes unused for more than 5 minutes can be evicted. The multi-turn prompt caching pattern in the Messages API covers this with two markers: `cache_control` on the final message and `cache_control` on the system message. If the system message has been evicted, the next request adds it back to the cache. In the Python SDK:

```python
client = anthropic.Anthropic()

response = client.messages.create(
    model="claude-opus-5-6",
    max_tokens=1024,
    system=[
        {
            "type": "text",
            "text": "...long support instructions",
            "cache_control": {"type": "ephemeral"},
        }
    ],
    messages=[
        # ...earlier turns
        {
            "role": "user",
            "content": [
                {
                    "type": "text",
                    "text": "I'm back. Where were we?",
                    "cache_control": {"type": "ephemeral"},
                }
            ],
        },
    ],
)
```